**Moving to Claude Enterprise through the self-serve flow**

An organization upgrading from a Claude Team plan through the self-serve flow should first be sure that Enterprise suits it, because this change cannot be undone. It will need enough seats for every member (at least 20), a per-user spend limit, a starting usage balance for the entire team, and its payment details. The flow begins at claude.ai/upgrade with the "Get Enterprise plan" button, followed by "Upgrade an existing organization," where the Team organization is picked. After a look at the order summary, "Confirm upgrade" submits the migration to self-serve Enterprise.